**The Spend Limits endpoints of the Claude API (beta)**

The Claude API includes a beta group of organization endpoints for spend limits. Their paths begin with `/v1/organizations/spend_limits`, and the HTTP method decides the operation.

Two operations address the collection as a whole. A `POST` to `/v1/organizations/spend_limits` sets a spend limit. A `GET` to the same path lists the organization's spend limits.

Two more operations address one limit, which the path identifies by its `spend_limit_id`. A `GET` retrieves that limit, and a `DELETE` deletes it.

```
POST   /v1/organizations/spend_limits
GET    /v1/organizations/spend_limits
GET    /v1/organizations/spend_limits/{spend_limit_id}
DELETE /v1/organizations/spend_limits/{spend_limit_id}
```

The period of a spend limit is described by the type `BetaSpendLimitPeriod`. It has exactly three possible values, which are `"daily"`, `"weekly"` and `"monthly"`.

A fifth endpoint under the same prefix reports on members. It is named List Effective Spend Limits:

```
GET /v1/organizations/spend_limits/effective
```

This call returns, for each member, the effective spend limit and the period-to-date spend. One row of that report is a `BetaSpendSummary` object, and each such row covers a single member.

The two list calls are easy to confuse because their paths differ only by the final segment. The plain `GET /v1/organizations/spend_limits` lists the limits that belong to the organization. The path ending in `/effective` lists each member's effective limit together with what that member has spent so far in the period.